Some Claude Code sessions receive their credential from the host environment, which injects it, and such a credential can't be changed from within that session. To publish or read artifacts in this situation, the way forward is to start a session signed in to claude.ai. You know this case applies when host-environment injection is stated in the error `Artifacts need a claude.ai login`.